Attaching an MCP server to a Claude API request in Java, or turning on context editing, puts the request on the beta endpoint, `client.beta().messages()`. The classes for these features therefore come from the Java SDK's beta-endpoint package, `com.anthropic.models.beta.messages`. For MCP it offers `BetaRequestMcpServerUrlDefinition` and `BetaMcpToolset`; for context editing it offers `BetaContextManagementConfig`. The builder calls have these shapes:

```java
// MCP connector (beta)
.addMcpServer(...)
.addTool(BetaMcpToolset.builder().mcpServerName(...).build())

// Context editing (beta)
.contextManagement(BetaContextManagementConfig.builder()...)
```